**My plan is to switch on compaction, tool clearing and the memory tool together on day one. More context management is better, right?**

Not automatically. Each of those Claude API layers brings its own configuration to tune and its own interactions to understand. The Claude Cookbook guide on context engineering (March 20, 2026) recommends starting with the one that matches the bottleneck you actually observe. If a long dialogue is filling the window, that points to compaction, which summarizes the whole transcript. If bulky tool output that the agent could re-read is piling up, tool-result clearing fits, since it replaces old results with short placeholders. If a new session starts with no knowledge of what earlier sessions learned, the memory tool is the match, because it stores notes outside the context window. Identify which kind of growth you face first, then pick that layer.